Alignment between marketing and sales, along with lead quality, can be measured by the share of marketing's qualified leads that sales accepts. A lead that meets marketing's qualification criteria is a marketing qualified lead (MQL); once accepted by sales it counts as a sales qualified lead (SQL). Dividing SQLs by MQLs yields the MQL to SQL conversion rate, listed among the pipeline metrics of the performance-report skill in the marketing plugin of Anthropic's knowledge-work-plugins repository.